The early-access live progress pane of the Code Modernization plugin for Claude Code has three commands, and they are typed bare, without the plugin's `/code-modernization:` prefix:

```
/modernize-panel
/modernize-review-pane
/modernize-sign
```

The first shows or hides the pane, which sits beside the transcript. The second reviews the flagged rule cards in the pane. The third fills in the plan's approval block.